**Calling List Plugin Versions with curl**

List Plugin Versions, in Anthropic's Plugins API for Claude Enterprise organizations, can be called from the shell with curl. The command reads the Plugin's ID from `$PLUGIN_ID`, sends the `anthropic-version` header, and passes the key from `$ANTHROPIC_API_KEY` as a bearer token in the `Authorization` header:

```bash
curl https://api.anthropic.com/v1/organizations/plugins/$PLUGIN_ID/versions \
    -H 'anthropic-version: 2026-10-21' \
    -H "Authorization: Bearer $ANTHROPIC_API_KEY"
```